A freelance developer bills her clients for API usage and wants to know which mid-range model her coding assistant picks by default, and what it costs. She runs Claude Code, Anthropic's agentic coding tool, against the Anthropic API.

Version 2.1.284 of Claude Code added Claude Sonnet 5.5 and made it the default Sonnet model on the Anthropic API. Its model ID is `claude-sonnet-5-5`. The model has 1M context and is priced at $2/$10 per Mtok (million tokens), with cache reads at $0.20/Mtok. That cache-read figure belongs to Sonnet 5.5 specifically, because cache-read prices differ by model.

She should check which release she has installed. The default did not stay fixed: version 2.1.354 later added Claude Sonnet 5.6 (`claude-sonnet-5-6`) and made it the default Sonnet model on most plans and providers.